A machine learning researcher starts a long cleanup task on a remote GPU machine through an SSH session in Claude Desktop, closes her laptop and goes home. In the morning the task is far from finished, and she suspects the server crashed.

Other causes are possible, because a task can stop or wait while Claude Desktop is disconnected. One is that Claude needed an approval or an answer from her. Another is that Claude Code's sign-in on the remote machine expired. In that case the task either waits until Desktop reconnects, or stops with the message `Claude Code on <host> stopped when its sign-in ended`, where `<host>` names the remote machine.

To get a stopped task moving again, she opens its session in Claude Desktop and selects **Try again**, or sends a message in the task's conversation.